`install records under names that no version of Claude Code can use were removed from installed_plugins.json` is a note from `claude plugin list`. It means a record in `installed_plugins.json` was stored under a key that isn't a valid plugin id, which makes it unusable by any version of Claude Code. Such records are copied into a file named `installed_plugins.set-aside.<date>.<hash>.json` and dropped from the list. Everything else in `installed_plugins.json` loads normally.